Part of a car-rental company's damage-note assistant runs in Kubernetes and part on VMs, all identified by SPIRE. The developer writing its Claude API access rules is hunting for the one official layout that workload names must follow.

No fixed layout exists, because the operator defines the path in a SPIFFE ID (`spiffe://<trust-domain>/<path>`). In Workload Identity Federation, a federation rule's `subject_prefix` matcher is compared with the token's `sub`, which is the SPIFFE ID, so it should reflect the scheme that the registration entries actually use. Two schemes are common:

- `spiffe://<trust-domain>/ns/<namespace>/sa/<service-account>`, which the `ClusterSPIFFEID` resource in spire-controller-manager emits by default.
- `spiffe://<trust-domain>/host/<hostname>/<service>`, used for VM and bare-metal workloads.

The developer reads the registration entries for each half of the deployment and writes `subject_prefix` values in the matching form, such as `spiffe://prod.example.com/ns/inference/sa/worker` for a pod.